An IT administrator at a school district is building a settings form for the district's automated agents. Each field has a "remove" button, and she needs to know which buttons to disable.

Her form calls the Update Deployment endpoint of Claude Managed Agents, `POST /v1/deployments/{deployment_id}` (beta header `managed-agents-2026-04-01`), which edits a deployment, meaning a configured agent instance. Four fields can be changed but never cleared: `agent`, `environment_id`, `initial_events` and `name`. A fifth, `async_tools`, cannot be null. Those five should have no remove button.

Removal works for `budget`, `description`, `resources`, `schedule` and `vault_ids`. All five accept null. In addition, `description` is cleared by an empty string, and `resources` and `vault_ids` by an empty array. For fields the user did not touch, the form should omit them, which preserves the stored values.